The monthly smart reports limit in a Claude Enterprise organization includes reports run by delegates, the team leads or department heads given access to report on assigned groups, departments, or cost centers. Delegates also share the organization's limit on how many reports can be running at once, so their activity counts against both limits.